To give a Claude API agent an instruction mid-session that carries operator authority and is not read as user text, first check what the model supports. A model lacking support for system-role entries in the conversation needs the fallback: put the instruction in a `<system-reminder>` text block inside the user turn. A supporting model accepts `{"role": "system", ...}` directly in `messages[]`, the form known as a mid-conversation system message.